**Preventing an MCP server from calling the deployment's API**

An MCP server could call the API of a self-hosted Claude Managed Agents deployment if an agent's access token carried one of the deployment's single sign-on audiences. The risk arises when the authorization server that exchanges workload authorization grants for agents' tokens also issues the single sign-on tokens. Its administrator prevents this by excluding those values from agents' tokens. They are the `audiences` of the deployment's `auth.issuers` entry.